**Anthropic-hosted environments versus self-hosting in Claude Code**

Anthropic-hosted environments run Claude Code cloud sessions, which are sessions that execute somewhere other than the developer's machine, with no infrastructure for your team to run or maintain. They are the better fit for most teams. Self-hosted environments, in public beta on Team and Enterprise plans and off by default, exist for teams whose network, tooling, or compliance requirements call for session execution on infrastructure they control. Choosing them means owning the operations: you build and maintain the image for the runners (the programs that execute sessions), operate the fleet, and control its network.